**Q: I noticed there's an extra event attached to Code with Claude. What's it called, and why did Anthropic add it?**

The second event is called Extended. Anthropic's explanation is that more people wanted to attend Code with Claude, its series of developer events, than the space could hold. In the company's words, "Demand for Code with Claude outpaced the room — so we extended." Anthropic responded by adding Extended in the same three cities, San Francisco, London and Tokyo. The added event has a narrower audience, since it is just for independent developers and early-stage founders.